**Q: We're a consultancy running Claude Desktop as a third-party deployment, and finance keeps asking how much Cowork usage belongs to each client's project. Is there any way to label that?**

Look at `usageTags`, a beta key that Claude Desktop v18.57950.1 (2026-12-08) added for third-party (3P) deployments. It provides tags, such as client, that people fill in on their Cowork projects.

Your organization's telemetry collector receives each project's tags together with its usage, so you can see what a project costs. Two things have to be in place for finance to get its numbers: people need to fill in the tags on their projects, and you read the tagged usage from your telemetry collector.